Elena's IT team deployed a Claude Code configuration file to the office workstations and assumed it now governed every session the company runs. Then an engineer working from a laptop that never received the file saw none of those settings take effect.

A `managed-settings.json` file applies only to sessions that run on the device that has it. That includes local Cowork tasks on that device, so a workstation with the file carries its settings into those tasks too. A machine without the file gets nothing from it. For a Claude Enterprise organization that wants one starting model everywhere, Organization settings > Models sets a default for new conversations in chat, Cowork, Claude Code, Claude for Office, Claude Design, and Claude Science. On devices where the file sets `model`, Claude Code CLI and IDE use that model instead.